**The Claude Managed Agents REST body clears a session budget with `"budget": null`. What's the equivalent in Go or PHP, where null is awkward?**

Each SDK and the CLI expresses that null differently in the session update:

| Client | Form |
| --- | --- |
| Go | `Budget: param.NullStruct[anthropic.BetaManagedAgentsBudgetLimitParam]()` |
| PHP | `requestOptions: ['extraBodyParams' => ['budget' => null]]` |
| Java | `.budget(Optional.empty())` |
| Rust | `.budget(Nullable::Null)` |
| C# | `Budget = null` |
| Python | `budget=None` |
| TypeScript | `budget: null` |
| Ruby | `budget: nil` |
| CLI | `--budget null` |

All of them lift the session's spending cap and automatically resume work that had paused on reaching it. The removal is permanent: a session whose budget was removed won't accept a new one. Claude Managed Agents is a beta feature.